**Q: I'm new to this. I assumed I could just reference Zoom's native SDK from my C# project like any other .NET library. Is that wrong?**

It is. The "SDK Wrappers and GUI Integration" guide in the Zoom plugin (a partner-built Claude plugin in Anthropic's knowledge-work-plugins repository) states that the native Zoom SDKs are written in C++. Using them from another language, or with a GUI framework, requires either a wrapper or direct integration. For C# on Windows, the guide's route is a wrapper written in C++/CLI, which sits between managed .NET code and the native SDK and exposes it to C#. On Linux, the guide's Qt, GTK and headless cases work with the C++ SDK in native C++.